**Locating Cowork's folders after the merge with chat**

Two kinds of folders matter to a Claude Desktop user whose account has moved to the experience that joins Claude Cowork and chat. Folders the user granted Cowork access to are listed under Trusted folders. The folder where Cowork saved its own work hasn't gone away, and it appears in Settings as Storage folder. These names apply on Pro, Max, and Ultra accounts that the staged rollout has reached, and on Team and Enterprise plans with Chat and Cowork unified on.